**Q: For page two of my federation rules in the Claude API, I just send `page=2`, right?**

That's a reasonable guess, but `page` isn't a page number. List Federation Rules (`GET /v1/organizations/federation_rules`) paginates with an opaque cursor, a string that you pass back as is. Every response has a `next_page` field. Copy its value into the optional `page` query parameter to fetch the following page:

```bash
curl -G https://api.anthropic.com/v1/organizations/federation_rules \
    --data-urlencode "page=$NEXT_PAGE" \
    -H "Authorization: Bearer $TOKEN"
```

`$NEXT_PAGE` is the previous response's `next_page`, and `$TOKEN` is an OAuth access token with the `org:admin` scope (not an Admin API key). Once `next_page` comes back null, there are no more results.